**Q: I assumed `acceptEdits` in the Claude Agent SDK waves through every file operation, but some of Claude's requests aren't auto-approved. Is that a bug?**

No, the `acceptEdits` permission mode has deliberate exceptions. Claude Code doesn't auto-approve the request when Claude does any of these:

- Works on a path outside the working directory and the directories you added (`add_dirs` in Python, `additionalDirectories` in TypeScript)
- Writes to a protected path
- Uses `rm` or `rmdir` to remove a path that Claude Code recognizes as a critical path
- Runs `touch` with, for example, an option, a glob, or a prefix such as `timeout 5` or `LANG=C`

So although `touch` is on the mode's list of auto-approved filesystem commands, a `touch` call that carries an option or a glob doesn't qualify.